**Q: I'm new to Managed Agents and working in TypeScript. Where in the client do I find the methods for a session's events?**

They live under `client.beta.sessions.events` in the Anthropic TypeScript SDK (anthropic-sdk-typescript). Managed Agents sessions are a beta feature, so the path starts with `client.beta`. The namespace has three methods: `list`, `send` and `stream`. All three take the session's ID, `sessionID`, as the first argument, followed by an object of request parameters.

```ts
client.beta.sessions.events.list(sessionID, { ...params })
client.beta.sessions.events.send(sessionID, { ...params })
client.beta.sessions.events.stream(sessionID, { ...params })
```

Use `send` to post events to the session. The other two are for reading: `list` returns a page of events and `stream` streams them.